An IT director at an architecture firm has been asked to give staff access to Claude. Some colleagues want to chat with it, others write code, and he would rather not hand out a separate license for each tool. He also needs a way to administer it all.

Claude Enterprise in AWS Marketplace fits that request. Anthropic says it lets companies give employees Chat, Claude Cowork and Claude Code in a single seat, with enterprise admin controls. One seat per person therefore covers all three. Among the ways to use Claude with AWS, this is one aimed at employees doing everyday work, as opposed to developers building products. The director's next step, as Anthropic advises, is to contact the firm's AWS or Anthropic account team.